An operations lead loaded his Claude Desktop data onto a new laptop from a zip file. His Monday report didn't run, his saved routines seem inactive, and one add-on he uploaded long ago is missing altogether.

An export from Claude Desktop on third-party (3P) moves saved skills, uploaded plugins, and scheduled tasks, but they arrive turned off. He turns on the ones he wants. Plugins and skills are under **Plugins > Your plugins > Show all**, listed as **Not active**. Scheduled tasks are under **Scheduled** in the Claude tab or the **Code** tab. Before turning on a scheduled task, he turns it off on the old device, or it runs on both.

The missing add-on may have another cause: plugins uploaded in the **Code** tab on a version before 4.23118.0 don't move, and he uploads them again on the new device.